Some failed joins by a Zoom meeting bot are worth repeating only within a time limit taken from the meeting's schedule. The Zoom plugin's Meeting SDK Bot (Linux) guide sets two such limits. Where the rule is to retry up to the start time, because the meeting hasn't started, the error is `MEETING_FAIL_MEETING_NOT_START`. Where another attempt is allowed only while it is still before the end time, the error is `MEETING_FAIL_MEETING_NOT_EXIST`, which the guide reads as a meeting not started.